**Checking links, phone numbers and digital footprints in Claude**

Someone who wants to check a link, a phone number or a digital footprint through Claude, or to generate a password or get product recommendations there, can find matching features in a single connector in the Claude marketplace on claude.com. Those five features appear under the names Link Checker, Phone Number, Digital Footprint Checker, Password Generator and Product Recommendations, and together they make up the listed contents of the Bitdefender connector.